Late in a sprint, a developer on a beekeeping-supplies shop is told to call a Claude API endpoint that has no matching method anywhere in the Anthropic Go SDK. Her first draft builds a second HTTP client by hand, and she worries about losing the retry settings on the client that she already configured.

The second client is unnecessary. The SDK's client exposes HTTP verb methods, including `client.Get` and `client.Post`, for undocumented endpoints. Calls made this way respect the `RequestOptions` set on the client, meaning the settings passed to `anthropic.NewClient(...)`, and retries are among them.

```go
var params map[string]any
var result *http.Response
err := client.Post(context.Background(), "/unspecified", params, &result)
if err != nil {
	// handle error
}
```

She replaces the placeholder path `/unspecified` with the real one, fills in `params`, and deletes her hand-built client.